`output-styles/*.md` files define output styles in Claude Code. An output style is a custom instruction set that adjusts how Claude works, and it is the file type to edit when you want to change how Claude formats responses. Output styles are supported at project scope, in a repository's `.claude/` directory, and at global scope, in `~/.claude/`, which covers all your projects.